Before wiring Claude into a greeting-card generator, a developer wants a minimal Java test that sends one prompt and shows a short poem arriving bit by bit. He needs to know how to describe the request and where to send it.

The Claude Java SDK describes a request with `MessageCreateParams`, built through its builder. The SDK's streaming example sets the model to `claude-opus-5-6`, sets `maxTokens` to `64000L`, adds one user message and passes the result to `client.messages().createStreaming(params)`.

```java
MessageCreateParams params = MessageCreateParams.builder()
    .model("claude-opus-5-6")
    .maxTokens(64000L)
    .addUserMessage("Write a haiku")
    .build();

try (StreamResponse<RawMessageStreamEvent> streamResponse = client.messages().createStreaming(params)) {
    streamResponse.stream()
        .flatMap(event -> event.contentBlockDelta().stream())
        .flatMap(deltaEvent -> deltaEvent.delta().text().stream())
        .forEach(textDelta -> System.out.print(textDelta.text()));
}
```

The streaming choice is made by calling `createStreaming`, and the builder in this example sets only the model, token limit and message. Replacing the string in `addUserMessage` turns the test into a card prompt.